GitLab has integrated AI throughout its DevSecOps platform, according to Anthropic's customer story on the company's use of Claude. The features cover four kinds of work: generative coding, interactive chat, planning summarization, and explaining and remediating software vulnerabilities. The story says GitLab hit its stride with this integration when more advanced AI models became available.